**Q: I'm new to the riv2025-long-horizon-coding-agent-demo and see both `bedrock_entrypoint.py` and `claude_code.py`. Which does what?**

`bedrock_entrypoint.py` is the main orchestrator of this archived re:Invent 2025 demo. It clones the repo, reads the `PROJECT_NAME` environment variable, resolves the path to the build plan, sets up the environment and then spawns `claude_code.py` as a subprocess. It handles both GitHub mode, where work comes from issues, and legacy mode.

`claude_code.py` is the agent session manager. It wraps the Claude Agent SDK and loads `BUILD_PLAN.md` (the full project specification), the system prompts and the example tests. While the session runs, it manages the conversation loop, screenshots and git operations. The first file prepares a run, and the second conducts the session with the agent.